Reading a tool result lowers the number of tokens that claude-sonnet-5-6 sees as remaining under a task budget, just as generating thinking, a tool call or output does. The model learns the current figure from a signal that the server adds throughout the conversation and keeps updated during the agentic loop. That signal is the budget-countdown marker, which Claude receives when a request uses the Claude API's task budgets beta (header `task-budgets-2026-03-13`) to set an advisory token total.